Priya, a designer, is laying out a call sheet for a plumbing firm and asks how the blocks of content should be boxed, and how round the corners should be. In Anthropic's Small Business plugin, the artifact style guide answers with what it calls the ledger-card pattern. Content sits in bordered panels: a card surface, `--paper-raised`, placed on the page background, `--paper`, and outlined with the hairline color `--line`.

```css
.panel {
  background: var(--paper-raised);
  border: 1px solid var(--line);
  border-radius: 6px;
  padding: 1.5rem;
}
```

The `6px` corner is described as a slight, deliberate radius, as opposed to `rounded-lg` applied everywhere by default. That restraint fits the guide's view of these pages as back-office tools for an owner: "A ledger, not a landing page." Priya puts each block of the call sheet in a `.panel` with `1.5rem` of padding.